Promotion to organization admin or billing on Claude Platform gives a member automatic access to all workspaces, the divisions that organize the organization's API usage. Demotion works in reverse but leaves manual assignments in place: an admin or billing member who becomes a user or developer loses access to all workspaces except those where a role was manually assigned to them.